**Do I have to update IAM policies before using beta features?**

We're on Claude Platform on AWS and about to start sending the `anthropic-beta` header on some calls. I went looking for beta-specific actions to add and came up empty. Am I missing something?

You aren't missing anything, because a beta variant of a route needs no separate IAM action. Each action in the `aws-external-anthropic` namespace also authorizes requests to its routes that carry the `anthropic-beta` header.

A principal allowed `CreateInference`, for example, is authorized for `POST /v1/messages` with or without that header. A policy change comes up when you start calling a route whose action the principal hasn't been granted.